**`CLAUDE_CODE_WARN_DISK_FREE_GIB` in Claude Code**

`CLAUDE_CODE_WARN_DISK_FREE_GIB` sets a low-disk threshold as a whole number of GiB, such as `10`. When free space on the working directory's filesystem falls below that amount, Claude Code warns Claude with a system reminder that says how much is free. The reminder stays off if the variable is unset, equals `0`, or is anything other than plain digits. It requires Claude Code v2.1.304 or later. Set it in the environment that launches Claude Code, because a copy delivered through a settings `env` block is ignored.

```bash
export CLAUDE_CODE_WARN_DISK_FREE_GIB="10"
claude
```